**`FORCE_HYPERLINK` in Claude Code**

`FORCE_HYPERLINK` is an environment variable that overrides Claude Code's detection of terminal hyperlink support. Use it when link text in the status line, the script-driven bar at the bottom of the interface, appears but isn't clickable. Set it before launching Claude Code:

```bash
FORCE_HYPERLINK=1 claude
```

In PowerShell, set the variable in the current session first:

```powershell
$env:FORCE_HYPERLINK = "1"; claude
```